Forum moderators for a gardening community see agent suggestions in a PHP admin panel, which filters the events of a Claude Managed Agents (beta) session. Once the PHP SDK is upgraded for Claude API version `2026-10-21`, the filter refers to an enum case that the SDK no longer ships.

Required properties with a single possible value used to have their own enum, such as `Anthropic\Beta\Sessions\Events\ManagedAgentsTextBlock\Type::TEXT`. They are now plain strings that default to that value, as the `type` of `Anthropic\Messages\TextBlockParam` already was. Nearly all are the `type` of a Managed Agents class under `Anthropic\Beta`. The filter therefore checks the string:

```php
// Before
$event->type === Type::AGENT_MESSAGE->value;

// After
$event->type === 'agent.message';
```

Optional properties are the exception. The `type` of `Anthropic\Beta\Environments\BetaPackages`, for example, is still an enum.